Reading through a session for a moving company's quote builder, Omar found a helper he had never created. He had listed just one, a box-count estimator, yet his lead agent had written a brief for another and given it work.

He was looking at an inline agent. In Claude Managed Agents (beta), inline agents are agents that the coordinator defines itself and delegates to. They run on the coordinator's model with all of its tools. The `subagents.inline_agents` setting is on by default, so a coordinator is not limited to its listed roster until the setting is disabled. In Python:

```python
"subagents": {
    "type": "enabled",
    "predefined_agents": [box_estimator.id],
    "inline_agents": {"type": "disabled"},
}
```

Leaving the default suits jobs whose helpers cannot be predicted. Disabling it suits a roster meant to pin cheaper workers or narrow tool sets; when dynamic workflows are on, the same change is needed under `workflows`.